An MCP client that resumes a push stream from an old cursor can be hit with a large burst of backlogged events at once. Poll delivery bounds results with `maxEvents` and `hasMore`, but push delivery has nothing comparable in the protocol, so only server-side pacing and TCP backpressure slow the burst. Should high-throughput use cases demand more, credit-based flow control could arrive as a later, non-breaking extension. The Model Context Protocol Events extension (SEP-3415, created 2026-10-05) acknowledges this gap as reconnect replay in push mode.